**Will the agent carry on without memory if mounting breaks?**

*My guess was that a self-hosted Managed Agents worker skips an unmountable memory store and the session runs anyway, maybe with a warning event.*

That guess is wrong on both counts. If a store can't be mounted at the moment the worker claims the work item, the worker fails that item. The session also emits no error event. It remains `idle`, with `requires_action` as its stop reason.

So a session in that state shortly after a claim points to the worker's log, where the mount error is written. Once the host problem named there is fixed, sending `user.interrupt` to the session re-queues the work, and the next claim retries the mount.